**Where do I find the specific reason for a 403 when revoking a Claude API key?**

So I heard the revoke call can fail with something called `api_key_requester_unconfirmed`, and I went hunting for it in the response headers and the status line with no luck. Where does that string show up?

**Answer:** Look in the response body. For the Claude API's Revoke API Key endpoint (`POST /v1/organizations/api_keys/{api_key_id}/revoke`), a specific error code appears as the value of `error.details.error_code`. Parse the body, open `error`, then `details`, and read `error_code`. The endpoint's two specific codes are `api_key_requester_unconfirmed` and `sandbox_egress_restricted`, and both come with HTTP status 403, so this field is what distinguishes them. The endpoint can return the general HTTP errors as well, so keep a fallback path for those.